A developer who sees an entry in a chat message's `artifacts` field and looks for it in the output of `GET /v1/compliance/apps/code/artifacts` will not find it. The Claude Compliance API treats message-level Artifacts as their own resource, outside the List Code Artifacts results. Their content is fetched through a different route, `GET /v1/compliance/apps/artifacts/{artifact_version_id}/content`.